**Checking what a new trace export will actually send**

Priya, a platform engineer, has just registered her team's OpenTelemetry collector with the Claude API. She wants to confirm which settings were applied before she tells colleagues to expect data.

The response to her call already has the answer. The beta endpoint `POST /v1/organizations/telemetry_destinations` returns a `BetaTelemetryDestination` object, and its `traces` field holds the four trace settings of the destination:

- `content_mode`: what the exported spans contain
- `enabled`: whether the destination receives traces
- `endpoint_url`: the full URL that traces are posted to, or `null` if none is set
- `max_content_bytes`: the most bytes of content in one exported span, or `null`

Because Priya left `traces` out of her request, every setting took its default. She should see `content_mode` as `metadata_only`, `enabled` as true, and `null` for both `endpoint_url` and `max_content_bytes`.